**`--ablation none`, judge-free graders and `skippedPaidGraders`**

`--ablation none` makes `claude plugin eval` in Claude Code (v2.1.269 or later) run one arm with no no-plugin baseline; use it wherever the delta against that baseline isn't needed. It is one of three practices for predictable eval costs. The second is to give quick suites that run on every change only graders that don't call a judge model. The third concerns charts: result documents marked `partial: true`, and runs with `skippedPaidGraders`, should stay out of any trend.